The IDC study of Claude Code, which Anthropic sponsored, examined how four enterprises use Claude Code across the software development life cycle. It also looked at the value those four companies have realized from it. Anthropic shares the study's findings under the title "Understanding the business value of Claude Code."